**Telling the Claude API which vault to delete**

An identifier such as `vlt_011CZkZDLs7fYzm1hXNPeRjv` is a vault ID in the Claude API, recognizable by its `vlt_` prefix. To delete that vault, the caller places the ID in the URL, directly after `/v1/vaults/`, and sends a `DELETE` request. The beta Delete a Vault endpoint writes its path as `/v1/vaults/{vault_id}`, and the placeholder is its single path parameter: a string called `vault_id` that uniquely identifies the vault.